Moving Zoom Video SDK frame processing onto a worker thread requires the frame to outlive the callback that delivered it. The partner-built Zoom plugin in anthropics/knowledge-work-plugins, which lists this as a performance tip, achieves it with a reference: the callback confirms one can be added, adds it, and pushes the frame onto a queue. The worker pops the frame, processes it, and has to drop that reference afterwards. The calls involved are `CanAddRef()` and `AddRef()` inside `onRawDataFrameReceived()`, and `Release()` on the worker.

```cpp
YUVRawDataI420* frame = m_frameQueue.pop();
if (frame) {
    ProcessFrame(frame);
    frame->Release();
}
```